# Glossary: Organization Terms in the Claude Compliance API

**Directory endpoints.** The Compliance API endpoints that expose a Claude Enterprise organization's linked organizations, the users in each, the roles defined on each, and its groups with their members. Groups are either role-based access control (RBAC) groups or groups provisioned through SCIM (System for Cross-domain Identity Management). These endpoints serve three jobs: seeding eDiscovery user lists, building reporting dashboards, and reconciling group membership against an external system of record.

**Effective-settings endpoint.** The complement to the directory. For one organization at a time, it returns which data-privacy, security, and capability settings are actually in force.

**`uuid`.** The field on List organizations records that serves as the canonical organization identifier for later lookups, for example `91012d09-e48b-438e-a489-1bebfd8fa6f9`. Most other Anthropic APIs use an `org_`-prefixed form instead.

**`organization_uuid`.** A field on Activity Feed, chat, project, and session records. Its value equals `uuid`, so the two can be joined with no conversion.

**`organization_id`.** One name with two formats. On Activity Feed, chat, and project records it identifies the same organization in `org_`-prefixed form, and on chat and project records it is deprecated, with `organization_uuid` as the replacement. In an effective-settings response it is a bare UUID with the same value as `uuid`.

**`organization_ids[]`.** A filter available when querying the Activity Feed, retrieving chats and messages, and listing remote sessions. Values may be given as `uuid` or in the `org_`-prefixed form.